A developer building a Zoom integration may need to know which classic OAuth scope goes with a given Zoom API, such as a Zoom Contact Center call under one of the `contact_center_*` scopes. The Zoom plugin for Claude answers this with a scope-by-scope list, drawn from developers.zoom.us/docs/integrations/oauth-scopes/, that pairs every scope with a description and its associated APIs. That list is the OAuth skill reference `classic-scopes.md`, found under `partner-built/zoom-plugin` in the GitHub repository anthropics/knowledge-work-plugins.